LlamaParse, a document-processing plugin in the Claude marketplace, makes a cost and accuracy claim in its own listing. The wording is that LlamaParse "helps you achieve the Pareto frontier in cost and accuracy, enabling you to read documents at 4x lower token costs and up to 5x higher accuracy." The accuracy figure carries the qualifier "up to", while the token cost figure is given as a plain 4x.